On macOS and Linux, only the user who runs VS Code can read the auth token that lets the Claude Code CLI connect to the editor. The Claude Code VS Code extension achieves this by storing the token for its `ide` MCP server in a lock file with `0600` permissions. If that file isn't in `~/.claude/ide/`, look in `$CLAUDE_CONFIG_DIR/ide/`, which is the location used when VS Code starts with the `CLAUDE_CONFIG_DIR` environment variable set.